**One `axt-verify` state file for all child orgs, or one each?**

One each. When a parent-organization Compliance API key verifies the Access Transparency transparency logs (beta) of several child organizations, run a separate verification per child and give each run its own state. With `axt-verify`, Anthropic's open-source verifier, that means a distinct `--org` UUID and a distinct `--state` file for every child.

Each child has a separate log with its own origin, the fixed string identifying that log. A state file that belongs to another origin makes `axt-verify` exit with status `2`, a usage or configuration error. Exports need the same treatment: `events FILE` fails any event whose `organization_uuid` differs from `--org`, so split a multi-child export by organization before verifying.